**`left_click` in the Claude Messages API browser toolset**

`left_click` is the browser tool in the Claude Messages API that performs a left-click, and its input type is `BrowserLeftClickInput`. It can be aimed in two ways: at a viewport coordinate, which is a pixel position in the browser viewport, or on an element by reference, which identifies a page element through a value returned by an earlier `read_page` or `find` result. This differs from `left_click_drag`, whose two endpoints must both be coordinates.